Smart reports in Claude Enterprise, which show how an organization uses Claude, refuse to run for a delegate whose selection no longer exists. A delegate is a member permitted to report only on assigned groups, departments, or cost centers. If one of them tries to run a report with a deleted group, or with a department or cost center value that is gone, the report is refused and the delegate can pick again.